**First time doing this. Could you walk me through the clicks for registering an Azure key in the Claude Console and checking that it works?**

Start at **Encryption keys** on the Data retention page, where Claude Platform lists customer-managed encryption keys (CMEK).

1. Click **Add key**.
2. Type a **Display name**, select **Azure Key Vault**, and click **Continue**.
3. Confirm that your key has the **Organization tag** shown in the dialog box.
4. Fill in **Vault URI**, **Key name**, and **Tenant ID**, leave **Client ID** empty, and click **Add**.
5. Find the key in the list and click **Verify** beside it.

A passing check displays **Connected**. A failing one displays **Connection failed**, and a missing organization tag is one cause. Attaching the key to a workspace is a separate step afterward, and it can't be undone.